**Q: I assumed that `"ttlMs": 0` from an MCP server means "no expiry, keep it forever". My client now shows old resource contents. Did I misread it?**

Yes, zero means the opposite. Under Model Context Protocol version 2026-07-28, `ttlMs` is the server's hint for how many milliseconds a client may cache a result such as `ReadResourceResult` or `ListResourceTemplatesResult`. There are two cases:

- When `ttlMs` is 0, the response SHOULD be considered immediately stale, and the client MAY re-fetch it every time the result is needed.
- When `ttlMs` is positive, the client SHOULD consider the result fresh for that many milliseconds, counted from the moment it received the response.

A value of 60000, for instance, gives one minute of freshness after receipt.